A solutions architect at a travel agency has been asked to scope customer-support features for the company's web properties, and she first wants to know which kinds of web integration she can choose among. The Zoom plugin, a partner-built Claude plugin in the anthropics/knowledge-work-plugins GitHub repository, includes a Contact Center web reference titled "Web Lifecycle and Event Model". It describes four runtimes, each with its own ordered steps:

- the Contact Center App Runtime (Zoom Client)
- the Web Campaign SDK Runtime
- the Video Client Runtime
- the Smart Embed Runtime

The starting points differ: the app configures SDK capabilities, the campaign SDK loads a script with an API key, the video runtime creates a client, and Smart Embed loads an iframe. She can read the file at `partner-built/zoom-plugin/skills/contact-center/web/concepts/lifecycle-and-events.md` and compare the four sequences.